**I've been running our managed Gmail MCP server for a while and noticed a `download_gmail_attachment` tool. Did Google ship that?**

No, Claude Desktop puts it there. From version 19.56994.0 on, when Claude Desktop on third-party inference has a `managedMcpServers` entry pointing to Google's Gmail server, the app adds `download_gmail_attachment` to that server. Claude calls it to open and save attachments from an email, with a limit of 12 MB per attachment. Keep the name in mind when you write the server's `toolPolicy`: you can give the tool its own rule, but your rule for `get_message` also governs the download, and the stricter rule wins when both exist.